**Testing an app in three fold positions**

A developer who wants to see an app on a folding device, closed, half open and open, can do so from Code in Claude Desktop. Xcode 27.1 or a later version has to be in place. Third-party deployments did not have this yet when it shipped. The capability is iPhone Duo support in the iOS Simulator pane, added by Claude Desktop v6.6395.0 on 2026-11-17.